A gateway may handle streaming correctly while its non-streaming route is broken, so that Claude Code's non-streaming retry after a failed stream ends in `API returned an empty or malformed response`. In that situation you can stop Claude Code from making the fallback request, although a `404` from the streaming endpoint will still trigger it. The variable to set is `CLAUDE_CODE_DISABLE_NONSTREAMING_FALLBACK`, with the value `1`.